Claude Haiku 5.5 should be expected to use more tokens than Claude Haiku 4.5 for the same text, Anthropic tells developers who are moving their code to the new model. Tokens are the units in which text is counted for pricing and size limits. Anthropic includes this point in its list of reasons that code written for Claude Haiku 4.5 can break.